Prompt caching on the Claude API reuses a prefix, meaning the leading bytes of a rendered prompt that are identical between requests. When the first 1K tokens differ on every request, no such prefix exists. Setting a breakpoint in that situation buys nothing: each call pays the cache-write premium and none of them ever reads the entry back. Prompts that vary from their very beginning should omit this marker:

```json
"cache_control": {"type": "ephemeral"}
```